Bookings at Priya's wedding photography studio have slowed, and she suspects that couples are telling her staff something on the phone that nobody has pieced together. The studio handles its calls and texts through Quo, a business phone system that has a plugin in the Claude marketplace. The Quo listing says that users who connect Quo can ask Claude questions about their customer interactions to uncover two things: patterns in what customers are saying, and where opportunities may be lost. This works because the connection gives Claude access to customer conversations across calls, text messages, and contacts. Priya would add Quo to Claude from the marketplace page and then ask, in her own words, what couples keep bringing up and where inquiries may be slipping away.